Before wiping his Claude Science files, a doctoral candidate dragged his thesis project's folder onto an external drive and assumed that his chats with Claude came along.

They didn't. In the Claude Science desktop app, conversations aren't in a project's folder. Copying the project's folder from inside the data folder (`~/.claude-science`, or `%USERPROFILE%\.claude-science` on Windows) is one way to save files, and using **Download** on an artifact is the other. A conversation is saved separately, as a JSON file. To keep all conversations in the app, he must not delete the data folder or the folder shown under **Settings > Storage > Data location**.

Because the app has closed (standalone access ended December 16, 2026, or January 8, 2027 for Enterprise), he should also add his work to Claude at claude.ai/move-claude-science before deleting anything.